**Quick curl to list vaults?**

*Need a copy-paste command for the Claude API. No SDK.*

Put your key in the `ANTHROPIC_API_KEY` environment variable and run this against the beta List Vaults endpoint, `GET /v1/vaults`:

```bash
curl https://api.anthropic.com/v1/vaults \
    -H 'anthropic-version: 2026-10-21' \
    -H 'anthropic-beta: managed-agents-2026-04-01' \
    -H "Authorization: Bearer $ANTHROPIC_API_KEY"
```

The key travels as a bearer token in the `Authorization` header. Since the command has no query parameters, the defaults apply: you get the first page, up to 20 vaults, newest first, without archived vaults. A successful 200 response holds the vaults in `data` and a `next_page` token, which is null when there are no more results.